Rolling out AI security server checks to part of a Claude Enterprise organization first requires an empty exclusion list, because Inference hooks allow exclusions or selected roles and never both. Under **Who is inspected**, turn on **Limit by role**, which starts in the mode that inspects everyone apart from excluded roles (**Everyone except excluded roles**). Remove any excluded roles, then change **Inspect** to the other mode, **Only selected roles**.